Swapping the `cma-server` label for a value of your own is possible in self-hosted Claude Managed Agents, on those model calls that include `metadata.user_id`. Calls to Amazon Bedrock, to Claude Models on Google Cloud (Google managed), and to a gateway with another request format never carry the field, so your value is not sent on them. The server setting that holds your identifier is `inference.metadata.user_id`.